`task-budgets-2026-03-13` is the beta header required to use a task budget with Claude Opus 5.6 on the Messages API. A task budget informs the model of how many tokens it has for a full agentic loop. The feature is in beta, and trying it is a recommended change for applications that migrate from Claude Opus 4.8, Claude Opus 4.7, Claude Opus 4.6, Claude Opus 4.5, or Claude Opus 4.1.